**Q: Is it true that Anthropic Sandbox Runtime (srt) needs no extra packages on macOS or Windows?**

Yes, neither platform has additional dependencies. On macOS, srt uses `sandbox-exec` with custom profiles. On Windows, it relies on a helper program called `srt-win.exe`, which is bundled with the npm package for both x64 and arm64, so there is nothing separate to download.

Windows does need one piece of setup, though. A one-time elevated `windows-install` step is required, run once per machine:

```powershell
npx @anthropic-ai/sandbox-runtime windows-install
```

Windows support is alpha. Linux is the platform with packages to install: `bubblewrap`, `socat` and `ripgrep`.